Environment keys belong to the workers that poll a self-hosted Claude Managed Agents server. A worker is an `ant beta:worker` command or an SDK worker, and it takes work from the server and runs the agent's shell and file tools in your sandboxes. Its environment key authenticates the work queue of one environment and the sessions of that same environment. Workers have no need for the inference credential, which the server holds for model calls.